"Cloud code execution and file creation" is a setting in Claude Enterprise's Organization settings; some consoles still show it as "Code execution and file creation". Skills require code execution, so this setting must be turned on along with Skills before members can use any skill at all. A skill here means a folder of instructions, scripts, and resources that Claude loads when a task calls for it.